**A claimed spare's query throws**

Pointing a spare Claude Code process at a missing folder, or at a project whose settings set `env`, `agent`, or `model`, can lead Claude Code to refuse the claim. This concerns `SpareProcess`, returned by `prewarm()` as an alpha feature of TypeScript Agent SDK v0.3.282 or later. The query from `claim()` ends by throwing, and a try block around its loop lets your code carry on. The prompt hasn't run, so use `query()` to start the session. Before the throw, the already-sent prompt receives an error result whose text begins with `not_claimed`.